**I want to pause a Claude agent deployment from a shell script. What JSON do I need to put in the body, something like a paused flag?**

No JSON is needed. Pausing a deployment in the Claude Managed Agents beta is a POST with no request body, and the deployment to pause is identified in the URL. With `DEPLOYMENT_ID` and `ANTHROPIC_API_KEY` set in your shell, this curl command calls the Claude API:

```bash
curl https://api.anthropic.com/v1/deployments/$DEPLOYMENT_ID/pause \
    -X POST \
    -H 'Content-Length: 0' \
    -H 'anthropic-version: 2026-10-21' \
    -H 'anthropic-beta: managed-agents-2026-04-01' \
    -H "Authorization: Bearer $ANTHROPIC_API_KEY"
```

`-X POST` sets the method, and `Content-Length: 0` declares the empty body. The API key travels as a bearer token in the `Authorization` header. A 200 response returns the deployment object.